**What to switch on before handing out reporting access**

Kwame is the Owner of a university research institute's Claude organization. He plans to let lab heads look at how their own groups use Claude and wants the setup ready before he announces anything.

He will be using delegated access to smart reports, which lets non-admins run reports on Claude usage for the groups, departments, or cost centers assigned to them. Two organization-level conditions come first. The institute must be on a Claude Enterprise plan, and "Smart reports" must be turned on in **Organization settings > Capabilities > Analytics**.

The Enterprise plan carries exceptions: smart reports aren't available with customer-managed encryption keys (CMEK), a HIPAA configuration, or a hybrid deployment, nor for Claude Code in organizations using zero data retention. Kwame also needs each lab head on the **Custom roles** access level, set in **Organization settings > Members**.